A warehouse inventory agent looks up stock levels all day in one long conversation. Its developer arranged for old lookups to be cleared almost as soon as they go stale, a few at a time. The context stays small, yet the cost per session has gone up.

The feature involved is Claude's context editing, which clears stale tool results. Each clear costs a prompt cache write. The cache is a byte-exact prefix match, so the part affected by a change is written again instead of read. A write to the 5-minute cache costs 1.25x the input price, while a read costs a small fraction of it, differing by model. Many small clears mean paying for many writes.

The developer should clear in a few large batches, letting stale lookups accumulate and then removing them together. Comparing net session cost before and after the change shows whether context editing pays for this agent.